In a voice memo, the owner of a genealogy-research service asks for family-history narratives to be written "by Opus", with no number attached. The freelancer building the feature sees several Opus versions and first types `claude-opus-5`, assuming the shortest ID follows the latest release.

That assumption picks the wrong model. On the Claude API, an unversioned request for "opus" corresponds to `claude-opus-5-6`, which is also the ID for "opus 5.6". The string `claude-opus-5` belongs to Claude Opus 5, a separate version that applies when someone says "opus 5". The freelancer sets the model to `claude-opus-5-6` and can read its live limits from the Models API with the Python SDK, where `client` is the SDK client:

```python
m = client.models.retrieve("claude-opus-5-6")
m.max_input_tokens   # context window (int)
m.max_tokens         # max output tokens (int)
```